**What is `requires_action`? It showed up as the stop reason on an idle event from my Claude Managed Agents session, right before my Java program quit with the task half done.**

That stop reason says the session is waiting on you, the client, for example to allow or deny a paused tool call. The agent has not finished. Your program most likely quit because its loop treats every `isSessionStatusIdle()` event as the end, and that is a mistake. Guard the `break` in your event loop so that it fires only for other stop reasons:

```java
if (event.isSessionStatusIdle()) {
    // requires_action: waiting on you, keep streaming
    if (!event.asSessionStatusIdle().stopReason().isRequiresAction()) break;
}
```

With this check in place, the Java SDK loop continues past a `requires_action` idle. Answer each paused call at its own tool-use event.